`role_ids` is a read-only attribute of the `anthropic_beta_rbac_group` data source in the Anthropic Terraform provider (public beta). It holds the RBAC Role IDs attached to the RBAC Group, where RBAC means role-based access control.

```
role_ids (List of String)
```

Role attachment is managed in the admin settings and is read-only on this API, so the attribute reports the attached roles and does not change them.